**`--scope user` and `--scope project` in `claude mcp add`**

The `--scope` option of `claude mcp add` decides who can use an MCP server in Claude Code and in which projects. `--scope user` makes the server available to you in all your projects and saves it in `~/.claude.json`. `--scope project` shares it with everyone who clones the repository and saves it in `.mcp.json`. For a server named `rooms`:

```bash
claude mcp add --scope user rooms -- \
  uvx --from "mcp[cli]==2.4.0" mcp run /path/to/server.py
```

```bash
claude mcp add --scope project rooms -- \
  uvx --from "mcp[cli]==2.4.0" mcp run path/to/server.py
```